**I've always been told cosine similarity is the correct metric for embeddings. A teammate used a plain dot product on our Voyage AI vectors for the retrieval step that feeds Claude. Is that a bug?**

It isn't. Voyage AI embeddings work with dot-product similarity, cosine similarity, or Euclidean distance. The vectors are normalized to length 1, so cosine similarity is equivalent to the dot product, and the dot product can be computed more quickly. Unit length also means that cosine similarity and Euclidean distance rank results identically.

```python
import numpy as np
import voyageai

vo = voyageai.Client()
documents = ["Sample text 1", "Sample text 2"]
doc_embds = vo.embed(documents, model="voyage-4", input_type="document").embeddings
query_embd = vo.embed(["Sample query"], model="voyage-4", input_type="query").embeddings[0]

similarities = np.dot(doc_embds, query_embd)
print(documents[np.argmax(similarities)])
```